A `400` on a tile request to the beta Access Transparency log means the `level`, the `index`, or the partial-tile width was malformed. Asking for a position past the current tree size produces `404` instead. To build valid paths for the Compliance API's `GET /v1/compliance/transparency_log/tile/{level}/{index}`, write indexes for large trees in the `x001/234` form and append `.p/{width}` for a tile that is not yet full. These rules, along with the rest of the path grammar, are exactly those of C2SP tlog-tiles.